**What does "multimodel" mean on Claude Platform? I saw the word in a design review and assumed it was a typo for "multimodal."**

The word is spelled correctly, and it refers to how many models an application uses. A multimodel strategy on Claude Platform pairs a lower-cost Claude model with a frontier model, meaning a highly capable one. The application calls both models and divides the work between them, so no single model handles every step.

The reason for the pairing is billing: the work is arranged so that most tokens are charged at the cheaper model's rate. Two arrangements are common. An executor model can escalate hard decisions to an advisor model, or an orchestrator model can delegate bulk work to lower-cost worker models.